# Decision guide: pausing and resuming a Claude API telemetry destination

In the Claude API, a telemetry destination is an organization-owned OpenTelemetry target, made up of an OTLP/HTTP endpoint, the headers sent on every delivery, the settings for span content and a workspace scope. Its `state` decides whether it receives deliveries, and `POST /v1/organizations/telemetry_destinations/{destination_id}` changes that state.

**If you want deliveries to stop,** send this body:

```json
{"state": {"type": "disabled"}}
```

**If you need the spans from the paused period,** disabling won't preserve them for this destination. Spans produced while it is disabled aren't delivered later. A workspace's spans do go to every enabled destination that covers it, so a second enabled destination covering the same workspaces keeps receiving them during the pause.

**If the destination is already disabled,** sending the disabled state again leaves its `reason` as it was.

**If you want deliveries to resume,** send this body:

```json
{"state": {"type": "enabled"}}
```

**If you expect a clean health record after resuming,** note that enabling doesn't reset `delivery_health`. An error shown there right after the update may date from before the pause, so check its timestamp.

The update returns the destination object, which shows the outcome. In the example 200 response, `delivery_health.traces` holds `last_error`, `last_error_at` and `last_success_at`. It appears alongside `state`, `id`, `type` (`"telemetry_destination"`), `created_at`, `updated_at`, `display_name`, `endpoint_url`, `header_names`, `workspaces` and `traces`. The `traces` object has `content_mode`, `enabled`, `endpoint_url` and `max_content_bytes`.